**I assumed that heavy API use in my linked Console organization would get tacked onto my Claude Max bill. Should I expect an extra line on my next invoice?**

No. API usage in the Claude Console organization linked for monthly API credits is never charged to your Claude plan. That holds for the plans that offer these credits: Claude Max, Ultra, and Team. To see what credits you have, open the linked organization in the Claude Console and go to Settings > Billing, which lists each credit with its amount and expiry date. If a second receipt does show up alongside your web-purchased Max subscription invoice, check whether it's for usage credits, which are billed separately whether you bought them yourself or auto-reload did.